**Reading a whole corpus up front sounds expensive. How many questions do I have to ask before the knowledge-wiki build earns its cost back?**

About 240, on the figures of the benchmark in the README of the knowledge-wiki quickstart (anthropics/claude-quickstarts). That break-even point is measured against a larger model that searches the raw documents with no wiki. The README puts the one-time build at about $19 on the benchmark's average, while the run recorded in the quickstart's notebook cost about $16. Your numbers will vary with model, corpus and current pricing, and the notebook measures these costs on your own run so you can check the payback yourself.